`> LIMITED DATA` is a note that the `cold-start-interview` skill of Anthropic's law-student plugin (claude-for-legal repository) adds when the student shared fewer than 10 materials across the interview. It sits at the top of the plugin config, under the written-on date, and opens with "This practice profile was written from [N] materials." The note ends by recommending a new run after the student gathers more outlines, graded essays or old exams:

```
/law-student:cold-start-interview --redo
```